**Setting up both the privacy and AI governance plugins**

A team configuring both the privacy plugin and the AI Governance plugin from Anthropic's claude-for-legal repository should go through two onboarding interviews, one after the other. The subjects do share ground, including privacy impact assessments (PIAs), vendor assessments and policy frameworks. The stated reason for keeping them apart is a difference in orientation, large enough that a combined session loses sharpness. Claude receives this direction from the failure modes listed in `cold-start-interview`, the setup skill of `ai-governance-legal`, which warns against merging the two.